**Q: I'm new to QuickDesign. I assume the UGC video pipeline in its skill is only meant for long videos, and short talking clips use something else?**

No, it covers both. The UGC video pipeline is the file `pipelines/ugc-video.md` in the QuickDesign skill, which lives in the anthropics/claude-plugins-community GitHub repository. It describes itself as the official method for producing talking-avatar and UGC (user-generated content) promo videos with the QuickDesign CLI, the npm package `@quickdesign/cli`. Its opening line calls it "**the** method for talking-avatar UGC video production" and tells the agent to use it "for any spoken-script video, regardless of total length." A single short spoken clip and a long multi-segment promo therefore follow the same pipeline.